**Is there a switch to stop instruction files from loading?**

Only one: disabling the `read` tool. In a cloud environment on Claude Managed Agents (beta), reading a file can bring in instructions from that file's directory and each parent directory, as far up as the sandbox's working directory. Those instructions can reference more files anywhere in the sandbox with `@` and a path, for example `@/etc/hosts` or `@docs/setup.md`, and the chain loads five references deep at most. A package, archive or repository that someone outside your team can write therefore counts as untrusted input. The files to look for are named `CLAUDE.md` and `AGENTS.md`.